**Measurement before optimization: the logic of a cost search on Claude Platform**

An eval is a test set that scores the quality of an application's output. When a Claude-powered app has one, lowering its cost becomes a search with a defined target: spend less while quality stays equal or improves. The usual occasion is a migration, in which an app built on an older model and an older prompt moves to a current model. The whole procedure rests on the eval, since without a quality score nobody can tell a saving from a degradation.

The search adjusts several levers, such as the choice of model and the effort setting, and it takes them in a set sequence. Each step has its place because postponing it would corrupt or waste the work done in the steps between. The sequence opens with Step 0, the health of prompt caching.

Caching has a different status from the levers that follow it. A team searches over models and effort levels to find a good combination, whereas caching is configuration that must simply be correct. Its state decides whether any cost figure collected afterward is accurate. The most common way for it to fail is silent invalidation: the cache stops being reused and nothing announces the change. A cost comparison run in that condition measures the broken cache along with whatever the team meant to test.

Published figures on cost and quality trade-offs for Claude play a limited role in this process. They come from representative benchmark evals and help a team anticipate the general shape of its results. They do not predict the numbers for a particular app, so every such figure is measured again on the app's own eval.